Morgan Stanley Fund Services, the Morgan Stanley business that runs back-office operations for hedge funds, was embedding agents powered by Claude Opus 5.5 in its workflows as of December 18, 2026. Anthropic listed five areas for these agents: daily reconciliations, monthly net asset value (NAV) processes, investor servicing, financial reporting, and tax. The rollout was described as in progress.